Ravi covered his room booking tools with `if` checks, yet when the booking API stops responding, Claude receives only "Error executing tool find_available_rooms". His MCP server, which supplies Claude's tools, uses version 2 of the MCP Python SDK.

An `if` statement can't detect this problem, because there is no response to check. The library that calls the API raises its own exception, and since that isn't a `ToolError`, Claude gets no explanation. The tool should catch the exception and raise a `ToolError`:

```python
from mcp.server.mcpserver.exceptions import ToolError

# Inside find_available_rooms:
try:
    rooms = await api.get("/rooms")  # call the booking API
except httpx2.RequestError:  # no response arrived
    raise ToolError(
        "The booking API isn't responding. "
        "Tell the staff member to try again later."
    )
```

Here `api` is the connection to the booking API, and `httpx2` is the library that provides it. Ravi needs to catch only the exceptions he expects, such as a lost connection or a timeout. The SDK writes the rest to the MCP server's log.